During code review, Tom notices that a colleague's Model Context Protocol (MCP) server for a weather data service pops up a form in the client with a box for the user's API key. It works, and the colleague sees no reason to change it.

MCP proposal SEP-1036 (2025-07-22) calls this an insecure practice. Elicitation in the 2025-06-18 MCP specification was a mechanism for gathering non-sensitive information through structured, in-band requests, most commonly a form that the MCP client renders. API keys, passwords and other credentials must never transit through intermediary systems. Tom should ask for URL mode elicitation instead: the server sends `elicitation/create` with `mode: "url"`, and the user enters the key on a trusted page in their browser, bypassing the MCP client. SEP-1036 is a historical record, so the current MCP specification supplies the authoritative rules.